Choosing how to prove identity to Claude Platform on AWS, the Anthropic-operated route to Claude through AWS, depends on whether request signing is practical for the caller. Where it is, let the SDK client find AWS credentials and sign requests with SigV4. Where it is not, as in a browser or a simple script, mint a temporary key whose life never exceeds 12 hours and supply it through the client's `api_key` setting. That second option is called a short-term API key.